**`mode_updated_at` is null in my Claude Code managed settings config. Bug?**

That's expected. In the response from `GET /v1/organizations/claude_code/managed_settings/configuration`, `mode_updated_at` records when the managed settings mode (`organization` or `rbac_groups`) last changed. A `null` value tells you the mode has never been changed for your organization. Once it has changed, the field holds a date-time string in RFC 3339 format, such as `2019-12-27T18:11:19.117Z`, so your code should accept either a string or `null`. This endpoint is part of the Claude Code Managed Settings API, which is in beta and available only to Claude Enterprise organizations.